**Choosing a command in Claude's Product Management plugin**

The Product Management plugin in the Claude marketplace offers several slash commands, each tied to one kind of task. The questions below match a starting situation to the command that fits it.

**Do you hold raw material from users?** If you have interview notes or survey data and want to know what they add up to, choose `/synthesize-research`. It takes those two kinds of input and turns them into structured insights.

**Is the question about rival products?** When the subject is the competition, the matching command is `/competitive-brief`, which creates competitive analysis briefs.

**Is the question about your own product's numbers?** A look at product metrics calls for `/metrics-review`, the command that reviews them.

**Are you ready to describe something to build?** With a problem statement or a feature idea in hand, pick `/write-spec`. Its output is a structured PRD (product requirements document) that includes user stories, requirements prioritization, and success metrics.

Two of these commands involve metrics and are easy to confuse. Success metrics appear as one component of the PRD that `/write-spec` generates, alongside the user stories and the prioritized requirements. Reviewing product metrics is a separate task, and it goes to `/metrics-review`.

| What you have or need | Command | What it does |
|---|---|---|
| Interview notes, survey data | `/synthesize-research` | Produces structured insights |
| A view of competitors | `/competitive-brief` | Creates a competitive analysis brief |
| A check on product metrics | `/metrics-review` | Reviews the metrics |
| A problem statement or feature idea | `/write-spec` | Generates a structured PRD |